Dario's company sells event tickets, and his Claude integration shows the venue's seating-map website inside its interface. In his trial, the map appeared only after he gave it permission. He wonders whether buyers will get the same result once the integration is public.

The rules differ between testing and publication. Dario's interface is an MCP App, part of an MCP (Model Context Protocol) server that he added to Claude by URL as a custom connector. Where embedded sites are available for custom connectors, a website embedded in an MCP App loads during testing only after the tester allows it. After publication in the Connectors directory, the embedded website loads only if two conditions hold: the listing is Verified, and the listing allows the website's origin. A map that loads in Dario's test proves neither, so he needs a Verified listing that allows the seating map's origin.